**Q: How do I mute one person versus the whole meeting in Zoom's Client View?**

Two different methods on the `ZoomMtg` object handle those cases in the Zoom Meeting SDK Web Client View. `ZoomMtg.mute` targets a single participant by `userId`, and `ZoomMtg.muteAll` mutes everyone. The Zoom plugin for Claude (anthropics/knowledge-work-plugins) lists rate limits for both: 1 second for `mute()` and 5 seconds for `muteAll()`. Its Client View skill groups two more audio and video controls with them, `stopIncomingAudio` to stop incoming audio and `mirrorVideo` to mirror the video.

```javascript
ZoomMtg.mute({ userId, mute: true });
ZoomMtg.muteAll({ muteAll: true });
ZoomMtg.stopIncomingAudio({ stop: true });
ZoomMtg.mirrorVideo({ mirror: true });
```